**An old build server refuses to start the session**

Grace logs in to a long-lived Linux workstation in her lab, changes into a repository with no remote, and runs `claude --cloud`. No session starts. The terminal prints an error containing this text:

```
Not uploading this working tree:
```

Claude Code was trying to bundle her local repository and upload it for the cloud session. On macOS, Linux, and WSL, that upload needs git 2.31 or later and a checkout layout it supports. When a checkout doesn't meet those requirements, Claude Code doesn't start the session.

The error names the cause and says what to change, so Grace reads the rest of the message. In her case the installed git is older than 2.31. She updates git and retries the same command.